**Propagating an OpenTelemetry trace from an MCP client to a server**

To carry OpenTelemetry trace context along with a tool call, a Model Context Protocol (MCP) client adds it to the request's metadata, not to the tool's arguments. Under the 2026-07-28 specification, that metadata lives in `params._meta`, which also holds the required protocol version and client capabilities. The key for the trace value, written in W3C Trace Context format, is `traceparent`. The request below is illustrative and non-normative:

```json
{
  "jsonrpc": "2.0",
  "id": 2,
  "method": "tools/call",
  "params": {
    "name": "get_weather",
    "arguments": { "location": "New York" },
    "_meta": {
      "io.modelcontextprotocol/protocolVersion": "2026-07-28",
      "io.modelcontextprotocol/clientInfo": { "name": "ExampleClient", "version": "1.0.0" },
      "io.modelcontextprotocol/clientCapabilities": {},
      "traceparent": "00-0af7651916cd43dd8448eb211c80319c-00f067aa0ba902b7-01"
    }
  }
}
```